**Three wrong assumptions, corrected: Claude Managed Agents (beta) with the Claude PHP SDK**

**"The headers go first when verifying a webhook."** The order is the reverse. `$client->beta->webhooks->unwrap()` takes the raw body and then the headers:

```php
$event = $client->beta->webhooks->unwrap(file_get_contents('php://input'), getallheaders());
```

The method checks the signature against `ANTHROPIC_WEBHOOK_SIGNING_KEY` and gives back the typed event. When it does not return an event, it throws `Anthropic\Core\Exceptions\WebhookException`.

**"A session's files are listed with a `sessionID:` argument."** The listing is done on the beta files client, and the argument that receives the session ID is called `scopeID:`. A second named argument, `betas:`, carries `managed-agents-2026-04-01`. The files arrive in the `->data` array of the result.

```php
$files = $client->beta->files->list(
    scopeID: $session->id,
    betas: ['managed-agents-2026-04-01'],
);
```

To save one, pass its ID as a plain positional argument to `download()` and write the return value to disk without further conversion:

```php
$content = $client->beta->files->download($files->data[0]->id);
file_put_contents('output.txt', $content);
```

**"Retiring an environment means deleting it."** An environment is the object that sessions reference through `environmentID:`, and it cannot be deleted while any session still references it. For an environment that is in use, the alternative is archiving:

```php
$client->beta->environments->archive($environment->id);
```

The archived environment is read-only, and the sessions that already exist on it keep running. `$client->beta->environments->delete($environment->id)` applies to the case where no referencing sessions remain.